**Doesn't `@beta_async_tool` already give me this?**

*My Python tools use `@beta_async_tool` with the SDK's tool runner, so I figured Claude's async tools were covered.*

They're unrelated. `@beta_async_tool` and `AsyncAnthropic` concern async functions in your Python code. Async tools are a Messages API feature, on Claude Opus 4.8 and newer, in which you answer a call with a `tool_result` that has `status: "running"` and send the outcome later. The tool runner doesn't support that. A tool function can't return a running result, and when Claude calls the `wait` tool, the runner answers with its error for an unknown tool, such as `Error: Tool 'wait' not found`. Write the tool loop yourself and call the Messages API directly.